**Q: In the Anthropic Ruby SDK I was going to write `open_telemetry: {content_mode: :content}` to set the tracing content mode. Is that the right place for it?**

It belongs one level deeper. The OpenTelemetry content mode setting, `content_mode`, sits inside a `traces` hash, which in turn sits inside the client's `open_telemetry` option. Its value is written as a Ruby symbol, such as `:content`.

```ruby
client = Anthropic::Client.new(open_telemetry: {traces: {content_mode: :content}})
```

If you also pass a tracer provider, `tracer_provider:` goes beside `traces:` at the top level of the `open_telemetry` hash, while `content_mode:` stays nested:

```ruby
client = Anthropic::Client.new(open_telemetry: {tracer_provider: OpenTelemetry.tracer_provider, traces: {content_mode: :content}})
```